**Reconstructing role mappings after an identity provider connection is deleted**

Group-to-role mappings, which gave members of an identity provider group a particular role, are removed when their identity provider connection is deleted from the parent organization. To learn which ones were lost, read the Claude Compliance API feed at GET `/v1/compliance/activities`. Each removed mapping is reported with the matched group (`idp_group_name`), the role granted (`role`) and the owning organization (`organization_uuid`, which older events from before the field existed lack). These entries sit in the optional `role_mappings_removed` array of the `org_idp_connection_deleted` activity.